Daniel has just been given the Claude Ship Admin permission, and his first request is from a team that wants Claude to comment once per pull request instead of after each commit. He needs to find the control and confirm that the change took hold.

The control is the repository's **Review runs** setting in Claude Code Review, which chooses when pull requests get reviewed. Daniel opens **Organization settings > Claude Ship** on claude.ai, finds the repository in the **Repositories** table, clicks **Edit** on its row, and selects **Once after PR creation**. The choice saves as soon as he selects it.

To confirm, he checks the table's **Code review** column, which shows the setting in shortened form: Once per PR for **Once after PR creation**, Every push for **After every push**, and Manual for **Manual (@claude review)**.